A platform engineer is designing a service in which AI agents execute code they have just written. Two things trouble him: one job interfering with another, and long jobs being cut off before they finish.

CodeRabbit, which builds on Claude to validate AI-generated code, meets both needs with Vercel products, as Anthropic described on September 23, 2026. Vercel Sandbox handles isolation. It runs each agent's code in an isolated Linux microVM, a small virtual machine, with its own filesystem and network, away from other jobs and from CodeRabbit's own systems. Vercel Workflows handles duration. It coordinates the work so that long-running jobs can pause, resume and finish without hitting a time limit. The engineer's first concern maps to Sandbox and his second to Workflows.